**Monthly progress, Project maintenance and status updates in MCP groups**

A minimum of monthly progress on at least one SEP (an MCP proposal) or spec-related implementation is one way for a Model Context Protocol (MCP) group to show that it is doing its job. Maintaining a Project is the alternative, and either one is enough. If community moderators or maintainers ask for a status update, the request goes to the people in the informal Facilitator role. These are the expectations for Working Groups in SEP-1302 (created 2025-08-05), a Final proposal preserved as a record of the design as accepted.